To find out which Medicare Administrative Contractor serves a region, Claude can call `get_contractors`. Keeping up with recent Medicare Part B policy changes is the job of a pair of tools, `whats_new_national` and `whats_new_local`. A check on self-administered drug exclusions goes through `sad_exclusion_list`. These four are among the helper tools that the CMS Coverage connector makes available to Claude.